**Create a Vault on Google Cloud (Anthropic managed)**

Create a Vault on Google Cloud (Anthropic managed) is a `POST` to a `claude.googleapis.com` URL whose path contains the project, the `global` location and the workspace ID. The call creates a vault, the Managed Agents beta resource that stores credentials for agents during sessions. Authentication uses a bearer token printed by `gcloud`.

```bash
curl https://claude.googleapis.com/v1/projects/$ANTHROPIC_GOOGLE_CLOUD_PROJECT/locations/global/workspaces/$ANTHROPIC_GOOGLE_CLOUD_WORKSPACE_ID/invoke/v1/vaults \
    -H 'Content-Type: application/json' \
    -H 'anthropic-version: 2026-10-21' \
    -H 'anthropic-beta: managed-agents-2026-04-01' \
    -H "Authorization: Bearer $(gcloud auth application-default print-access-token)" \
    -d '{
          "display_name": "Example vault",
          "metadata": {
            "environment": "production"
          }
        }'
```